Developers who want a starting point for letting Claude control a desktop computer need a runtime environment, an agent loop, tools and an interface. Anthropic supplies reference implementations of each: Docker build files with all dependencies, an agent loop that can call Claude via Bedrock, Vertex or the Claude API, Anthropic-defined tools for computer use, and a streamlit app through which a person interacts with the loop. These pieces together make up the Anthropic Computer Use Demo, found under `computer-use-demo` in the anthropics/claude-quickstarts repository on GitHub.